Session-wide budget enforcement extends the limit found in Claude's Python orchestration mode example, where `MAX_TOTAL_SUBTASKS` bounds only what the model may queue in a single call to Workflow, the tool that launches parallel subagents:

```python
subtasks = all_subtasks[:MAX_TOTAL_SUBTASKS]
```

A production harness typically also keeps a running total of subagents launched across the whole session and refuses to exceed a hard cap. The cap exists so that a runaway plan cannot exhaust your quota.